**Operating a Claude Code mod's controls from the keyboard**

To step through the controls in a focused pane or band that a Claude Code mod draws, the user presses Tab. Activating the current control takes Enter, whether that means pressing a `Button`, submitting an `Input`, or making a pick in a `Select`. A button can also be pressed directly with its one-key hotkey. When a hotkey types a character rather than pressing its button, the cause is a focused `Input`, because a focused text field receives all printable keys.